**Reporting honestly on thin evidence**

Money for billed Claude API runs sometimes runs short of repeating the full eval, and sometimes a latency test was run just once. Both cases still yield something to report, provided the weakness is stated. With a limited budget, the repeats are made on part of the eval, and the outcome tells which way latency moved: a direction, not a number. With one run, the outcome is called indicative. The task count and run count appear next to the before and after figures.